A logistics company upgraded its freight-routing agent from `claude-mythos-5-1` to `claude-mythos-5-2` by changing one line. The model that the agent consults for planning stayed at `claude-mythos-5-1`, and requests started returning a 400.

The planning helper is configured through the Claude API's advisor tool (beta `advisor-tool-2026-03-01`). The request's top-level `model` is the executor, the tool definition's `model` is the advisor, and the advisor must be at least as capable as the executor. A `claude-fable-5-2` or `claude-mythos-5-2` executor accepts only two advisors: `claude-mythos-5-2` or `claude-fable-5-2`. Any other advisor returns a 400, and that includes `claude-fable-5-1` and `claude-mythos-5-1`.

The upgrade therefore needs a second edit, in the tool definition, which the team should roll out on new conversations:

```json
{"type": "advisor_20260301", "name": "advisor", "model": "claude-mythos-5-2"}
```